**Q: I've freelanced for years and I like to settle my rules once. After I write the AI policy from Claude Academy's AI Fluency for Creative Work course, I'm done with it, right?**

The course treats a personal AI use policy as a living document, so writing it once is not enough. It warns that a policy without revision triggers goes stale silently, with nothing to signal that it needs another look. Revision triggers are the things that will make you revisit the policy, and you name them as part of the exercise "Your Personal AI Use Policy". When you will revisit is also one of the three questions that anchor the policy.